**`Claude-User` and the `WebFetch` tool in Claude Code**

`Claude-User` is the name under which Claude Code's `WebFetch` tool began identifying itself in version 2.1.83, released March 25, 2026. The change was made for site operators: with that identifier, they could recognize traffic coming from Claude Code and allowlist it through their site's `robots.txt` file.